A peak-cell matrix from an scATAC-seq experiment may hold values other than 0 and 1, and such a matrix is converted to open-or-closed form ahead of model training with one line of Python:

```python
adata.X = (adata.X > 0).astype(np.float32)
```

The comparison marks each entry greater than zero, and the cast stores the result as 32-bit floats. A matrix that is already binary does not need the conversion. The scvi-tools skill in Anthropic's Bio-Research plugin includes this step because the model it trains works with binary accessibility; that model is PeakVI.